**Bind mounts for per-session sandboxes**

*I run one sandbox per session for self-hosted Claude Managed Agents. Surely I have to bind-mount the memory directories to the host, or the memories vanish with the sandbox?*

A bind mount isn't needed. The durable copy of each memory lives in the memory store itself, and the directories in the sandbox are local copies that your worker downloads and syncs back. What the sandbox-per-session pattern does require is that the sandbox image include a `/mnt/memory` directory that is writable, so the worker can create each store's directory beneath it. This applies to memory stores in self-hosted sandboxes, which are a beta feature on the Claude API.